A colleague who sees an Agent Skill called `utils` cannot tell what it does, and `helper` or `tools` would be no clearer. Swapping in `data`, `files` or `documents` points at a broad subject but still names no activity. Anthropic's Skill authoring guidance advises avoiding both sets of words as a Skill's `name`: the first three count as vague names, and the last three count as overly generic names.